**At what moment is the version in a `predefined_agents` reference decided? Is it each time a session starts?**

It is decided when you write the listing agent. In Claude Managed Agents (beta), the listing agent is the one whose `subagents` or `workflows` setting holds the `predefined_agents` list. The referenced version is set when that agent is created, and set again whenever an update to that agent includes the list.

If a reference omits `version`, it is set to the latest version at that moment and stays there. For example, a reference written while the other agent is at version 2 keeps pointing to version 2 after version 3 appears. An update to the listing agent that leaves the list out, such as a new description, doesn't move it.